Whether a binder design campaign has a single GPU machine or a cluster decides the form each GPU step takes: a tool run in the working folder in the first case (Route A), a batch job in the second (Route B). Paths stay relative to the working folder, which a cluster job sees as `/work`. The CPU steps follow Claude Code to whichever machine hosts it, and `jobs/` holds every step script next to its log. These conventions come from the step catalogue of binder-gauntlet in anthropics/life-sciences.